Getting a connection link in reply, after asking Claude in a direct message to add a repository from a registered GitHub Enterprise Server host, means your GitHub Enterprise account isn't connected on claude.ai yet. Follow the link to connect it, then repeat the request to add the repository. Claude Tag depends on this personal connection because one-to-one direct messages use the sender's own account for such hosts.